**Can I invite a new admin to our Console org via API? Which roles work?**

You can't invite someone as an admin this way, because the `admin` role cannot be assigned through the API. For Console and API organizations, the `role` parameter of the Claude API's Create Invite endpoint (`POST /v1/organizations/invites`, in the beta organization API) accepts four values: `user`, `developer`, `billing`, and `claude_code_user`. A request body for a developer invite is:

```json
{
  "email": "user@example.com",
  "role": "developer"
}
```

The accepted roles depend on the organization type. Claude Enterprise organizations use a different list, `user` and `managed`, so the four values above apply to Console and API organizations.